An online chess club's agent writes tournament recaps every two hours. Its volunteer maintainer wants a monthly look at only the attempts that went wrong, and has been scrolling through hundreds of successful entries to find them.

Claude Managed Agents (beta) can do the filtering. A scheduled deployment runs an agent on a cron schedule, and every trigger attempt writes a `deployment_run` record. ListDeploymentRuns lists those records for one deployment, and adding `has_error=true` narrows the list to failures:

```
GET /v1/deployment_runs?deployment_id=...&has_error=true
anthropic-beta: managed-agents-2026-04-01
```

The `deployment_id` is the deployment's `depl_` ID. Results are paginated, so one response may not hold every failure. Each failed record carries an `error.type`, such as `agent_archived_error`. The SDK method is `client.beta.deployment_runs.list` in Python and `client.beta.deploymentRuns.list` in TypeScript.